To observe hook activity (PreToolUse, PostToolUse, Stop and other events) in the same stream as the other messages, a Python program looks for `HookEventMessage` items. The CLI emits these events when an option introduced in version 0.1.74 of the Claude Agent SDK for Python is set. TypeScript SDK users know the equivalent as `includeHookEvents`; the Python spelling on `ClaudeAgentOptions` is `include_hook_events`.

```python
options = ClaudeAgentOptions(include_hook_events=True)

def is_hook_event(message) -> bool:
    return isinstance(message, HookEventMessage)
```